An airport parking operator's backend isn't written in Python, and its developer wants to know which piece of Anthropic's Python example support agent to carry over. The piece to port is the `ChatBot` class. It lives in `chatbot.py`, or the equivalent module in another language, and encapsulates the interactions with the Anthropic SDK.

The class has two main methods. `generate_message` calls the Claude API to produce a message, using `claude-opus-5-6` in the example. `process_user_input` handles each incoming customer message. In outline:

```python
from anthropic import Anthropic

class ChatBot:
    def __init__(self, session_state):
        self.anthropic = Anthropic()
        self.session_state = session_state

    def generate_message(self, messages, max_tokens):
        ...

    def process_user_input(self, user_input):
        ...
```

A helper, `handle_tool_use`, runs any tool that Claude requests. The example's Streamlit interface is Python only, since Streamlit is a Python framework, so the operator supplies its own front end.